**Q: Our monorepo is still pinned to TypeScript 4.9, and I assumed any 4.x compiler would be fine for Anthropic's Claude library. Is that so?**

No, 4.9 falls below the supported range. The Anthropic SDK for TypeScript (`@anthropic-ai/sdk`) supports TypeScript >= 5.0, meaning version 5.0 and anything later. To be on a supported setup, upgrade the compiler to at least 5.0 for the code that uses the SDK.

While planning that upgrade, check the runtime too, because it has a separate requirement. If the code runs on Node.js, the SDK supports Node.js 20 LTS or later, limited to versions that haven't reached end of life.